A technical writer is building an internal cheat sheet for a security plugin his company is adding to Claude. He has sorted most of the tools into large families, and five are left over.

In the Pi Security plugin from the Claude marketplace, the larger families are design reviews, findings, gatekeeper, remediation plans and threat models. The other five of its 21 tools are:

```
pi_knowledgebase_query
pi_playbook_comment_create
pi_playbook_task_query
pi_report_markdown_upload
whoami
```

He can file `pi_knowledgebase_query` under knowledge base, noting that `knowledgebase` is written as one word. The two playbook tools go together, one ending in `comment_create` and the other in `task_query`. Report upload has the single tool `pi_report_markdown_upload`. The last, `whoami`, deserves a note of its own as the only name without the `pi_` prefix.